The `id` of a Message Batch is the value to save right after `client.messages.batches.create` returns in the Claude API Ruby SDK. Processing can take up to 24 hours, and the calls that check status, read results or cancel all take that ID as their argument. Store it as soon as it is available.

```ruby
batch = client.messages.batches.create(requests: requests)
File.write("batch_id.txt", batch.id) # requests is an array of custom_id/params hashes
```